**Q: On an older Claude Code install, `claude mcp add --scope project` hangs in one repo and prints nothing at all. A colleague saw it eat memory in another repo until it died. Could a file cause this?**

Yes, check what `.mcp.json` is in that directory. Before Claude Code v2.1.257, commands that read the file, such as `claude mcp add --scope project` or `claude mcp remove`, waited forever with no output if `.mcp.json` was a FIFO (a named pipe). A symlink from `.mcp.json` to a device file like `/dev/zero` made memory grow until the process was killed.

From v2.1.257, these commands exit with `Can't read .mcp.json` when the file isn't a regular file. Replace it with an ordinary JSON file in the project-scope format, or delete it, then rerun.